**Could someone show me a Claude apps gateway policy that restricts one group's models and also sets Claude Desktop options just for them? It's for our contractors.**

Put a `cli` block and a `desktop` block in the same entry under `managed.policies` in `gateway.yaml`:

```yaml
managed:
  policies:
    - match: { groups: [eng-contractors] }
      cli:
        availableModels: [claude-sonnet-4-6]
        enforceAvailableModels: true
      desktop:
        isLocalDevMcpEnabled: false
        disableAutoUpdates: true
        banner: { enabled: true, text: "Contractor build: internal use only" }
```

The `match` line targets the `eng-contractors` group. Under `cli` are the Claude Code settings, here listing `claude-sonnet-4-6` as the available model. The `desktop` block carries three Claude Desktop keys written as flat names, and its presence also opts this policy in to `/user/bootstrap`, the endpoint Claude Desktop fetches its configuration from.